Eight is the number of AIG business lines that were using Claude as of March 31, 2026, as listed in Anthropic's case study "Reinventing commercial underwriting." AIG, a global insurance organization, had expanded a single underwriting tool to eight lines of business and was still scaling it across the company. That tool is Underwriting by AIG Assist.